**Q: First week with Rust and Managed Agents here. How do I set up a memory store, and how do I get rid of it afterwards?**

Use the beta accessor `client.beta().memory_stores()` in the Anthropic Rust SDK. To make a store, call `create(MemoryStoreCreateParams)`, which sends `POST /v1/memory_stores`. To remove one, call `delete`, which sends `DELETE /v1/memory_stores/{memory_store_id}` and returns `BetaManagedAgentsDeletedMemoryStore`. There is also `archive`, which sends `POST /v1/memory_stores/{memory_store_id}/archive`.

The remaining methods are `retrieve` and `update`, which call GET and POST on `/v1/memory_stores/{memory_store_id}`, and `list(MemoryStoreListParams)`, which calls `GET /v1/memory_stores` and returns `Page<BetaManagedAgentsMemoryStore>`. Awaiting `create`, `retrieve`, `update` or `archive` returns `BetaManagedAgentsMemoryStore`.